**Q: I've used enough early agent products to ask this up front: what does Claude Duet get wrong?**

Anthropic names three weaknesses for Claude Duet, its proactive agent, and ties them to its status as a research preview. First, it may misread a thread. Second, it may miscalibrate what is urgent. Third, it can miss something that arrives between its check-ins with you. These limits bear on features like the morning brief and the flagging of what needs you in your inbox and calendar. You can see what Claude Duet has done and is doing, and you can steer it.